**We haven't hooked up any maintenance software to Claude. Is the breakdown-diagnosis skill in Claude for Manufacturing useless for us?**

No. The breakdown-diagnosis skill, part of the Claude for Manufacturing plugin in the anthropics/claude-plugins-official repository, treats running without a live CMMS (maintenance management system) connector as its default situation. That is because Limble and other CMMS systems have to be added through `custom-connector`. The skill does say it is the one most affected when that connection is missing. Even so, it has a defined fallback: with neither Limble nor any other CMMS connector in place, it works from your maintenance export.